# Design note: where the browser runs for Claude's browser use tool

**Context.** The browser use tool is an Anthropic-defined client toolset, declared as one `browser_toolset_20260801` entry in the `tools` array of a Messages API request. Our application runs every call through an executor, the code that drives our browser automation. Nothing runs on Anthropic's side, so the environment is ours to secure.

**Host isolation.** The browser and executor go together in a dedicated container or virtual machine with minimal privileges. The browser starts from a fresh profile with no stored credentials, and the environment can't reach sensitive filesystems or internal networks. If we run another tool alongside the browser, it gets the same isolation.

**Network policy.** Reachable hosts are limited to a domain allowlist. The network layer enforces it, and the `navigate` handler re-checks it once redirects have been followed. Loopback, link-local, and private ranges are blocked, with exceptions only for a task that needs them.

**Tool surface.** The toolset entry declares 31 member tools, 27 of which are on by default. The other four, `javascript_exec`, `file_upload`, `read_console`, and `read_network`, appear only when enabled. We leave `javascript_exec` and `file_upload` off as a security measure until a task has a real need for one of them.

**Data flow.** Since the browser lives in our environment, the websites Claude visits see our executor's network identity. In the other direction, page content arrives at the API only through the tool results that we choose to return.

**Launch requirement.** Before browser use is switched on in the product, end users are told about the relevant risks and give their consent.